A sales team lead wants AI-drafted emails queued for her reps to look over and send themselves. She sees a draft in the chat, changes the subject of the pitch, and asks Claude to carry her version into the run. For this destination, the Common Room plugin's contact-actions skill says that won't happen.

The destination is a Salesloft AI email task: an email written by RoomieAI, Common Room's AI, that the owner reviews and sends from Salesloft. The skill treats drafts for it as a preview only. Claude is told to leave messages out of the run and to tell the seller that the email should be edited in Salesloft before sending. Her changes belong there, made by whoever opens the task in the queue.